**All results were sent, yet the request was rejected**

An application on the Claude API answers two tool calls but opens its user message with the sentence "Here is the output." The request fails, because results must come first and text may only follow them. Omitting the result for either call would fail in the same manner, as each `tool_use` block in the assistant response needs its own `tool_result`. Both mistakes produce an error that includes `tool_use ids were found without tool_result blocks immediately after`.